**Q: The check in Ship Your First Managed Agent has been running for over a minute. Is something stuck on my end?**

Probably not, since a wait of that length is expected. In Anthropic's Ship Your First Managed Agent workshop, each check takes one to three minutes, and so does each question you put to the agent. The reason is that `check.py`, the workshop's check script, runs the real agent against the live API. The dashboard's Metrics, Logs and Deploys pages work from mock data, but the agent being checked is real. Plan for one to three minutes whenever you run a check or ask the agent something.